**Typos in `allowed_tools`**

`allowed_tools` in the Python Claude Agent SDK holds tool names, and each one has to match the actual name of the tool. When an entry has the wrong server prefix or a spelling error, the agent may loop while trying to call the tool, which looks like a hang. Anthropic's Agent SDK workshop (anthropics/agent-sdk-workshop) advises checking the console: repeated failed tool calls are the sign of this problem.